One helper function in a sports-statistics site's backend attaches a spending limit to any agent job after the fact. It works on the weekly league recap but cannot cap a one-off match analysis that is already running.

Claude Managed Agents (beta header `managed-agents-2026-04-01`) treats the two cases differently. The one-off analysis is a session, a single agent run. A session's `budget` can be set only at creation. A session update can change or remove an existing budget, but never add one.

The weekly recap is a deployment, which fires sessions on a schedule. Its `budget` can be added where none exists, and re-added after being cleared.

The fix is to pass a budget whenever a one-off session is created:

```json
"budget": { "type": "limit", "max_list_cost": { "amount": "2500", "currency": "USD" } }
```

The `amount` is in cents, so this limit is $25.00.